The credential operations of the Claude Tag API hand control of a Bundle's secrets to your own systems. A Bundle is what holds the credentials Claude uses for outside services from Slack. With these operations, a pipeline or secrets manager adds credentials and rotates their secrets, an auditor checks which credentials a Bundle contains, and an organization makes Claude stop using a credential. The API is a beta, and access is restricted to Claude Enterprise organizations.